**I'm new here and my role in Claude for Government just says "User." Is that some kind of limited account?**

User is the Claude for Government role for people who use Claude but do not administer anything. Managing an organization's users, seats, and settings belongs to the other two roles, Owner and Primary Owner.

Your usage allowance and the Claude models open to you are set by your seat tier, which is listed on the same Account tab as your role. Check that field too: if it says "No seat assigned," you can sign in and see the portal but cannot send messages to Claude until you get a seat. Your organization's owner is the person to ask about either a wrong role or a missing seat.